**Q: If I push a plugin to everyone from our Claude organization settings, does that affect developers using Claude Code?**

It does. Organization plugins set to "Installed by default" or "Required" on a Team or Enterprise plan also install in Claude Code for users who sign in with their Claude account. That matters because of where things execute: in Claude Code, the plugin's hooks, sub-agents and MCP servers run on the user's own computer. A plugin marked "Required" can't be disabled there, so a developer has no way to switch it off. For that reason, review the plugin's hooks before you choose "Required" as its installation preference.